The `System` field of `anthropic.MessageNewParams` has the type `[]anthropic.TextBlockParam` in the Go SDK for the Claude API, so a system prompt is written as a slice of text blocks. Each block can carry `CacheControl`, the marker that prompt caching uses. Placing that marker on the final block of the slice caches the request's tools and its system prompt together.

```go
System: []anthropic.TextBlockParam{
    {Text: roleInstructions},
    {
        Text:         styleGuide,
        CacheControl: anthropic.NewCacheControlEphemeralParam(), // last block
    },
},
```